**Why a Microsoft 365 tool shows as blocked by your organization**

A user of Claude Desktop on 3P may find that a tool from the remote Microsoft 365 connector is absent from Claude's session while connector settings list it as blocked by your organization. Both signs come from the managed configuration on that device. An administrator has given the tool the value `"blocked"` under `toolPolicy` in the `m365` entry of `managedMcpServers`, as in this fragment for sending mail:

```json
"toolPolicy": {
  "outlook_send_mail": "blocked"
}
```

Claude Desktop drops any tool marked this way from the session, while the user's approved Microsoft Entra scopes remain as they were.